A backend developer at a travel company writes a job that looks up each new design project member in the staff directory. Some lookups fail, because the identifier does not resemble a user ID at all.

His job reads `design_project_member_added` activities from the Compliance API (`GET /v1/compliance/activities`), which record access granted to a Claude Design project. On that activity, the meaning of `principal_id` depends on `principal_type`. For "account" (a user), it is a tagged user ID such as "user_01HX...". For "compartment" (a named access group), it is the group's identifier. For "trusted_service" (an authorized agent), it is the service's identifier.

```json
{
  "type": "design_project_member_added",
  "principal_type": "account",
  "principal_id": "user_01HX...",
  "role": "editor"
}
```

The fix is to read `principal_type` first and run the person lookup only for "account" records, like the excerpt above.